**MCP, custom and web tool calls after a pause**

MCP and custom tool calls that were already sent can finish after you pause an agent on a self-hosted Claude Managed Agents server, even if the session history shows them as interrupted. Your application can also start a custom tool call at `paused`. Stop your application, and check the tool's own records. Those records matter for two more cases: MCP tool listings can retry, and web searches and fetches can run without appearing in the history.